**Hookify: Guardrails Written as Markdown**

Hookify is a plugin in the Claude marketplace, listed under the category "Claude settings". It lets a user create custom behavioral guardrails for Claude. A guardrail here is a rule that names an unwanted behavior and says how to respond to it. The rules are kept in simple markdown files, and creating them requires no code.

*What a rule does.* A Hookify rule has two possible responses to an unwanted behavior: it can warn about the behavior, or it can block it. The plugin's marketplace listing gives three examples of what rules can target, which are dangerous bash commands, debug code in production files, and hardcoded credentials.

*How a rule is configured.* The configuration is written as YAML frontmatter, which is a block of YAML settings at the top of a markdown file. Rules support regex (regular expression) pattern matching, and the matching works across four event types:

1. bash commands
2. file edits
3. user prompts
4. session stops

A Hookify rule is therefore not limited to shell activity. Edits to files, the prompts that a user submits and the stopping of a session are also events that rules can cover.

*Who publishes it.* The developer tier shown for Hookify in the marketplace is Verified. That label is applied to plugins that come from developers whose identity Anthropic has verified.